Model deprecations is a lineup-wide reference on Claude Platform. It reports the lifecycle status of every Claude model and is not confined to Sonnet or any other single family. Claude Sonnet 5.5 is among the models it covers; that model's status is Active (legacy), so it is still available, although Anthropic suggests considering a migration to Claude Sonnet 5.6. The page lives at https://platform.claude.com/docs/en/about-claude/model-deprecations, and retirement commitments appear there alongside the status information.